**Q: Memory notebook from the Claude Cookbook dies at setup with "ANTHROPIC_API_KEY not found". Bug?**

A: That is a deliberate early check. The Python memory and context management notebook tests for a key before it builds the Anthropic SDK client, and it raises a `ValueError` when none is set:

```python
if not API_KEY:
    raise ValueError("ANTHROPIC_API_KEY not found. Copy .env.example to .env and add your API key.")

client = Anthropic(api_key=API_KEY)
```

The message spells out the fix. Run `cp .env.example .env` in the notebook's directory, then put a key from https://console.anthropic.com/ into `.env` and rerun the cell. Once `API_KEY` holds a value, the notebook creates the client with `client = Anthropic(api_key=API_KEY)` and prints `✓ API key loaded`.